To run integration tests offline, the team behind a language-flashcard app keeps a fake server that imitates the Claude API. Oluwaseun Adeyemi is adding a canned reply for the case where the app asks for an experimental feature under a bad name, and his first draft is a flat object with one `message` field.

The real reply is nested. When the `anthropic-beta` header, which enables experimental features (betas), carries an invalid name or one the organization can't access, the Claude API answers `400` with this body:

```json
{
  "type": "error",
  "error": {
    "type": "invalid_request_error",
    "message": "Unexpected value(s) `invalid-beta-name` for the `anthropic-beta` header. Please consult our documentation at platform.claude.com/docs or try again without the header."
  },
  "request_id": "req_011CcnGfC9fELffo2EALu4Wd"
}
```

There are two `type` fields. The outer one is `"error"`, and the one inside `error` is `"invalid_request_error"`, next to `message`. The `request_id` that identifies the request sits at the top level.